**Lab report: four pause schedules, three prompt cache settings, two Claude Fable models**

**Question.** Prompt caching on the Claude API stores a request's prefix so that later requests read it cheaply. Which setting costs least when a session pauses?

**Method.** Anthropic ran an issue triage job on Claude Fable 5.1 (August 26, 2026, launch prices) and on Claude Fable 5.2 (list prices). The settings were the 5-minute cache, the 1-hour cache, and keep-alive. Keep-alive means the 5-minute cache plus a `max_tokens: 0` request on the unchanged prefix every 4 minutes, timed from when the previous request started.

**Results.** Mean USD per session, given as 5-minute / 1-hour / keep-alive:

| Schedule | Claude Fable 5.1 | Claude Fable 5.2 |
| --- | --- | --- |
| No pauses, 20 issues | 2.42 / 3.09 / 2.29 | 2.18 / 2.66 / 2.23 |
| 10% of turns paused, 20 issues | 4.50 / 2.96 / 2.36 | 4.16 / 2.82 / 2.29 |
| Every turn paused 6 minutes, 20 issues | 22.89 / 3.01 / 2.62 | 20.36 / 2.61 / 2.50 |
| 45-minute pauses, 5 issues | 1.68 / 0.59 / 0.71 | 1.43 / 0.53 / 0.65 |

**Observations.** The 1-hour cache came last only in the first row, where nothing paused. In each of the other three rows, the plain 5-minute cache was the most expensive setting on both models, and in the third row it cost more than eight times what keep-alive did. Keep-alive led the two middle rows, with the 1-hour cache second. The 1-hour cache won the 45-minute row.

**Limits.** The last row covers a 5-issue subset, so its amounts should not be compared with the 20-issue rows. Its keep-alive means exclude sessions that lost keep-alive requests.